The Zoom plugin's Meeting SDK Android guide, part of a partner-built Claude plugin in Anthropic's knowledge-work-plugins repository, splits an app into UI, orchestration, SDK facade and backend signing layers. It offers three reasons for doing so. The split keeps the SDK secret server-side, it prevents the UI from owning auth/security logic, and it enables a deterministic retry policy on join/start failures.